Section 10.1.1.2, Consent Procedures and Documentation, in the NIH/FDA clinical protocol template of the anthropics/healthcare clinical-trial-protocol skill has a cross-reference. When describing consent plans and special considerations for children or other vulnerable participants, it should be consistent with Section 5.5, Strategies for Recruitment and Retention. It should also address re-consent processes for children who become adults or emancipated during a study.